**Q: We merged the fix for our refused Claude Approvals policy file, but the open PRs still show the old failing check. How do I refresh them?**

Allow five minutes after the merge. Then post this comment on each open GitHub pull request whose **Claude Approvals** check, which reports who still has to approve, hasn't updated:

```text
@claude approvals rerun
```

Pull requests from forks need extra care. Read the change before you comment, and add the full SHA of the pull request's latest commit to the rerun comment.